`claude-fable-5-2` is the Claude API model ID for Claude Fable 5.2, and it replaces `claude-fable-5-1` when code migrates from Claude Fable 5.1. In Python, the edit is to the string that names the model:

```python
model = "claude-fable-5-1"  # Before
model = "claude-fable-5-2"  # After
```

Updating this ID is the first step of the migration. A review follows it, covering history edits, model switches, computer use, the advisor tool and evals.